An engineer at a small agency looks after three repositories, each listing Claude plugins for a different team. Every repository has its own hand-written checks, and they have slowly stopped agreeing with one another. She wants one check that behaves identically everywhere.

The `validate-plugins` action in the GitHub repository anthropics/claude-plugins-community was built for this. It provides canonical CI validation for Claude plugin marketplace repositories, meaning repositories whose marketplace file lists plugins. It is a single composite action that runs every check, and it is designed to be dropped unchanged into any `*-plugins` repo. She adds the same step to each workflow, pinned to a commit SHA:

```yaml
      - uses: anthropics/claude-plugins-community/.github/actions/validate-plugins@<PINNED-SHA>
        with:
          marketplace-path: .claude-plugin/marketplace.json
```

The action needs only the `contents: read` permission and no secret.